Color themes for the Claude Code interface can ship inside a plugin, each one saved as `themes/<slug>.json`. The file uses fields such as `name`, `base` and `overrides`. In `/theme`, the theme is listed under its `name` and marked as coming from the plugin, so this file in `my-plugin` appears as `Dracula`, marked as from `my-plugin`:

```json
{
  "name": "Dracula",
  "base": "dark",
  "overrides": {
    "claude": "#bd93f9",
    "error": "#ff5555"
  }
}
```